A translation-workflow service runs on Kubernetes, and its workloads already receive signed tokens. The team, which wants agencies to pay for their own AI usage, needs to tell Anthropic which issuer to trust and which tokens belong to its back end.

Both settings live on the **Client authentication** tab of the OAuth app in the Claude Console. They are part of setting up Linked billing, the beta Claude API feature where customers pay through their own Claude organization.

An Admin first selects the **Identity provider**, meaning the issuer that signs the back end's tokens, such as AWS, Google Cloud, or Kubernetes. To add one, the Admin clicks **Register a new issuer**, fills it in, and clicks **Register**. Next comes a **Subject pattern** that the tokens' `sub` claim matches, or claim conditions under **Advanced match options**. **Save** finishes the form.